**Ask the platform team: equipping a sales group with Agent Skills**

*Our sales reps use claude.ai, and we also run an internal sales assistant on the Claude API. The company has dozens of custom Agent Skills. Should we give sales all of them, and will they appear in both places?*

No on both counts.

Give sales a role-based bundle, which is a group of Skills limited to what one role does in its daily workflows. For sales that means CRM operations, pipeline reporting and proposal generation. Code review, deployment workflows and incident response belong in an engineering bundle, and report generation, data validation and audit preparation belong in a finance bundle. The aim is to keep each user's active set of Skills focused.

Before choosing, read two fields in the internal registry entry for each candidate. Dependencies tells you which MCP servers, packages or external services the Skill needs. Evaluation status tells you when the Skill was last evaluated and what the results were.

As for appearing in both places, custom Skills do not sync between surfaces. What you upload through the API for the assistant is unavailable to reps on claude.ai, and it would be unavailable in Claude Code too. The reverse also holds. You will upload and manage the bundle once per surface.

That leaves two copies to keep aligned, and the synchronization process is yours to build. Treat the Skill files in Git as the single source of truth and make both uploads from there.